SciSpace is a plugin listed in the Claude marketplace for working with academic literature. It does two jobs in sequence. First it searches 280M+ research papers, meaning more than 280 million, for literature reviews. Then it builds evidence tables from the results, with AI columns for methods, results, limitations and datasets. An evidence table is a table of studies whose added columns let a reader compare them side by side.